**`ruleId` and the editing of TRES rollup rules**

`ruleId` is the top-level request field that edits a PENDING rollup rule through the TRES Finance MCP connector. A pending rule can also be deleted and recreated. An active rule has no edit operation and must be recreated.

```json
{
  "ruleId": 456,
  "name": "ETH outflow gas — wallet-1 (daily)",
  "interval": "DAY",
  "createdBy": "AI",
  "rule": {
    "internalAccountId": 123,
    "assetId": "ethereum_native",
    "platform": "ETHEREUM",
    "balanceFactor": "OUTFLOW",
    "fees": "ONLY"
  }
}
```

Because pending rules may be auto-approved after a delay, the tres-rollup-rules skill for Claude Code edits one only when the user explicitly asks.